**Q: If I use triage-replies in the Meerko plugin for Claude, it answers my prospects on its own, doesn't it?**

Not as Meerko's Claude marketplace listing describes it. The triage-replies component does two things: it sorts new replies by intent, meaning what the person replying wants, and it drafts answers for you to approve. The answers are drafts, and the approval step belongs to you. This matches what the listing says about Meerko overall, which is that by default every email waits for your approval. To do this sorting and drafting, triage-replies uses the Meerko MCP server, which the plugin's four other components also use.